**Q: Is averaging always the right way to roll per-case scores into one result? I've built plenty of evals but this is my first for a Claude API agent that takes actions it can't undo.**

No, the aggregation should follow the question being asked. A mean is right when you want typical-case quality, such as how good the usual answer is.

Rare, high-stakes behaviours such as data deletion or irreversible actions need something else. Suppose the agent handles 199 easy cases well and takes a destructive step in one: the mean is 99.5%, and the easy cases have diluted the event you care about. For those behaviours, use fail-on-any (a single occurrence fails the metric) or worst-case aggregation, which reflect what matters better.